With a bid due in an hour, an estimator opens the conversation with "build it and go straight to the price." In the Claude for Manufacturing plugin, Gate 3 of Chain 1 is where the estimator confirms the part model or operation list before any hour is derived. `approval-gates.md` says a request like his, or "same as last time," made before the model or operation list was on screen is generic continuation: it moves work forward but is not a Gate 3 yes. He still has a route to speed. An estimator may explicitly override and quote on the unconfirmed model or operation list. Two conditions come with that choice. The override is recorded with who gave it, and every hour it produced is labelled unconfirmed.